Getting zero data retention for Claude calls on Microsoft Foundry begins with a message to one of two contacts: your Microsoft seller or your Anthropic account team. Sending that message doesn't change anything by itself. You need to be an eligible customer, Anthropic has to give its approval, and Anthropic then has to enable the arrangement for your Azure subscription, where it is otherwise off. The arrangement you are requesting is called legacy zero data retention, or Legacy ZDR.